**Interview with a platform engineer: why we built our own Managed Agents worker**

*Anthropic ships ready-made workers for self-hosted Claude Managed Agents. Why not use one?*

We use Claude Models on Google Cloud (Anthropic managed). In that setup you implement the worker yourself in place of the `ant` CLI worker or an SDK worker.

*What does the worker talk to?*

The Environments Work endpoints, directly. Self-hosted workers are in beta, so we keep that in mind.

*Describe what it does with a work item.*

It acknowledges the item, keeps sending heartbeats, and downloads whatever skills the agent has. When the work is over, it stops the item. That isn't the full list, since a custom worker is responsible for what the SDK workers do. We read the `environments` worker code in the Python, TypeScript and Go SDK repositories as our reference.

*Does it execute every tool call it sees?*

No. The session has a permission policy, and a call runs only if that policy allows it. For each call that runs, we return the outcome as a `user.tool_result` or a `user.custom_tool_result` event.

*Where do the tool calls actually execute?*

Every worker deployment has to settle that. In process means the worker that claimed the session runs its tool calls in one working directory shared by all sessions. The alternative has a poller launch a fresh sandbox per claimed session. We wanted per-session network controls and resource limits, which is the stronger isolation that sandbox per session exists for.